A forty-page supplier agreement lands on the desk of Omar, a lawyer at a food distributor. He needs to see where it departs from his company's usual terms, what edits to send back, and what the differences mean for the business.

Anthropic's Legal Productivity Plugin (GitHub repository anthropics/knowledge-work-plugins) has a command for this:

```
/review-contract
```

The command reviews a contract against the organization's negotiation playbook, the standard positions configured in the `legal.local.md` file. It does three things: it flags deviations from the playbook, generates redlines (proposed edits to the contract's wording), and provides business impact analysis.

Because the comparison is against the playbook, Omar should have his company's positions recorded there first. The plugin does not provide legal advice, and its AI-generated analysis should be reviewed by licensed attorneys before being relied on for legal decisions.